At 14:20 UTC, an hourly report of Claude token usage has no bucket for 14:00 to 15:00, because that hour is still running. The 13:00 to 14:00 bucket has ended, but only 20 minutes ago, so it may be partial or blank for now. Usage normally takes up to about 30 minutes after a request completes to appear, with longer delays possible. The same holds for minute and day buckets. This timing describes the legacy Usage and Cost API, supported for Claude Console organizations.